Priya runs data operations for an online marketplace. Every weekend her script sends tens of thousands of product descriptions to Claude for rewriting, one request after another. Nobody reads the results until Monday, and the bill keeps climbing.

Her workload fits the Message Batches API on Claude Platform, which processes large volumes of Claude requests asynchronously. Asynchronous means that she submits the requests in batches and collects the results later, instead of waiting for each reply in turn. The Claude Cookbook recipe "Batch processing with Message Batches API", written by Alex Albert and published in October 2024, put the cost reduction at 50%.

Priya opens that recipe at platform.claude.com/cookbook, where it is filed under Responses, and uses it as the guide for replacing her one-at-a-time loop with batches. The delay costs her nothing, because the descriptions aren't needed during the weekend.